# How API keys behave when a member leaves an organization

The Claude Admin API lets an organization manage its members, workspaces, invites, and API keys programmatically. Removing a member raises an immediate question about the keys that person touched, and there is no single answer. The outcome depends on the key type, and four cases each follow their own rule.

**Personal keys.** A personal key is linked to a user and carries that user's permissions. When the user is removed from the organization, the key stops working.

**Service account keys.** A service account (its ID begins with `svac_`) is a non-human identity, and a service account key acts as that identity. The key survives the departure of the person who created it. What ends it is the archiving of the service account.

**Workspace API keys.** These keys continue to work after a user is removed. Taking someone off the member list therefore does not disable them.

**Keys in the Claude Code workspace.** This workspace has a rule of its own. Every key in it is bound to the member who created it, so the key stops working at that member's removal.

| Key | After the user is removed |
| --- | --- |
| Personal key | Stops working |
| Service account key | Keeps working; stops if the service account is archived |
| Workspace API key | Keeps working |
| Key in the Claude Code workspace | Stops working when its creator is removed |

The four cases split into two groups. Personal keys and Claude Code workspace keys depend on a person's membership. Service account keys and workspace API keys outlast it.